**Q: Who reviews all this AI-written code? We can't possibly read every line anymore, but dropping human review entirely scares me.**

Human review does not disappear; it becomes targeted. In the Deploy stage of the AI-native software development lifecycle (SDLC), as laid out in Claude Academy's playbook, code passes through layers of agentic review, meaning review carried out by AI agents. Human review is reserved for regulated code and critical code. Reading every line is the traditional SDLC practice, at the opposite end of the spectrum. One thing holds in the Claude-supported model regardless of how much reviewing the agents take on: humans remain accountable for every decision that requires judgment.